A Safety Case or an Access Transparency record may need to be matched to the right customer by a platform that offers Enterprise Frontier Safeguards (EFS) on Claude Platform. Routine logging helps with that match. The platform saves two values side by side for every response that has a message ID: the user profile ID of the customer the request was sent for, and the `msg_...` ID itself.